Namespacing tool names means giving them a consistent prefix by service or resource, such as `github_` or `slack_`. With the Claude API tool search tool, which Claude uses to find and load tools on demand, the shared prefix lets one search match the entire group. Namespacing works together with two other habits: choosing clear, descriptive names and descriptions, and including keywords in descriptions that reflect how users describe their tasks.